The Zoom Server-to-Server (S2S) OAuth token request is a POST from the backend to `https://zoom.us/oauth/token`. As the OAuth guide of the partner-built Zoom plugin for Claude shows it, the body is sent with `Content-Type: application/x-www-form-urlencoded` and holds:

```
grant_type=account_credentials
account_id={ACCOUNT_ID}
```

An `Authorization: Basic` header carries the base64 encoding of `CLIENT_ID:CLIENT_SECRET`. Zoom validates the credentials and returns `access_token`, `expires_in`, `scope` and `token_type`. The app then sends the access token as a Bearer token on its API requests.